**Tracking joins, leaves, errors and passwords in a Zoom Video SDK session**

A Windows app built on the Zoom Video SDK learns of a successful join through `onSessionJoin()`. Leaving is reported in two forms, with no reason through `onSessionLeave()` and with one through `onSessionLeave(ZoomVideoSDKSessionLeaveReason reason)`. SDK errors arrive at `onError(ZoomVideoSDKErrors errorCode, int detailErrorCode)`. A session that requires a password triggers one callback and an incorrect password triggers another, both passing a password handler. Together these are the session lifecycle methods of `IZoomVideoSDKDelegate`.

```cpp
void onSessionNeedPassword(IZoomVideoSDKPasswordHandler* handler) override {
    // Called when session requires password
}
void onSessionPasswordWrong(IZoomVideoSDKPasswordHandler* handler) override {
    // Called when password is incorrect
}
```